**Event batches and MCP server removal: two new `400` errors**

Event batches and MCP (Model Context Protocol) server removals are both checked more strictly in self-hosted Claude Managed Agents 0.20.0 than in 0.18.0. A request can send at most 50 events, and a larger batch returns a `400` error, so it has to be split. A session update that removes an MCP server must remove the server's toolset too. An update that drops only the server returns `400`, and the agent keeps its access.